The Claude apps gateway brings four capabilities to Claude Code deployments. It provides login through corporate SSO (single sign-on), policy that is enforced centrally, access that is based on roles, and cost attribution for each user. These come as part of the gateway's function as a self-hosted control plane for Claude Code on Amazon Bedrock, Google Cloud, or Microsoft Foundry.